Two paths are open to a company shipping an agent product. It can leave Claude unmentioned, or it can reference Claude and follow Anthropic's lists of what is allowed and what is not. On the second path, a label such as "Claude Agent" is acceptable, while "Claude Cowork Agent" or visuals imitating Claude Code are not. Both paths are valid under the branding guidelines for Claude Managed Agents, a beta feature, because they make Claude branding optional for partners.